Ollie is debugging a GitHub workflow in which Claude fails to start, and he suspects his credential. Two shortcuts tempt him: printing the workflow's variables to the log, and pasting his key into an issue so that a teammate can check it. The Claude Code Action setup guide warns against both. API keys and tokens must never be shared in pull requests or issues, and logging workflow variables that might contain keys should be avoided. Ollie describes the failure in the issue without the key, and he leaves any variable that could hold a key out of his debug output. The key stays in the repository secret, referenced as `${{ secrets.ANTHROPIC_API_KEY }}`.